**Mixed models in one agent setup**

Picture a Claude Managed Agents (beta) session in which the main agent runs on a model that supports mid-conversation system context, while a subagent runs on a model that doesn't. The subagent's model plays no part in the support check. Reverse the arrangement, with an unsupported primary model, and the API refuses the event regardless of the subagents. The reason is delivery: only the primary thread receives a `system.message` event.